**The tool server is ready to join the trace, but nothing arrives**

An aquarium's maintenance assistant lets Claude look up tank readings through an MCP server. The team taught the server to read incoming trace context, yet its spans never land under the tool call. The client uses the Anthropic Python SDK with an `mcp` package older than 2.0.

Both ends have to cooperate. While the Anthropic SDK calls an MCP tool, its OpenTelemetry tool span is the current span. The MCP client library must send that trace context in `_meta`, and the server must read it before it can add spans beneath the tool span.

Python's `mcp` package sends it from version 2.0, so upgrading supplies the missing half. The C# `ModelContextProtocol` package sends it as well. The MCP SDKs for TypeScript, Go, Java, Ruby, and PHP don't do it on their own.